Each helper agent in a catering-supplier comparison tool starts its own stopwatch at zero, so a helper launched late in a job sees a small number and no hint that the customer is waiting.

Anthropic's elapsed-time technique, measured with Claude Opus 5.5 on the Claude API, handles teams differently. Every agent, lead and helpers alike, reads the same clock, a whole-seconds stamp such as `[elapsed 252s]` added to the newest `user` message before each request. The developer should keep one timer per job and share it.

The technique also uses one fixed sentence. It closes each helper's brief, and it follows a blank line at the end of the task in the agent's first `user` message:

```text
Compare three caterers for a 120-guest lunch.

Time matters here: do not spend time that can be avoided, and the earlier a correct result is obtained, the better.
```